**Q: Could someone show a full Ruby loop that notices failed tool calls? I only want to log them, and I'm unsure when to exit.**

With the Claude Ruby SDK's tool runner (beta), call `runner.next_message` repeatedly and examine the last history entry each time. Confirm that its `:role` is `:user` and its `:content` is an Array, then look for `:tool_result` blocks with `:is_error` set.

```ruby
loop do
  message = runner.next_message
  break unless message

  results = runner.params[:messages].last
  if results && results[:role] == :user && results[:content].is_a?(Array)
    results[:content].each do |block|
      if block[:type] == :tool_result && block[:is_error]
        logger.error("Tool error: #{block[:content]}")
      end
    end
  end

  break if message.stop_reason != :tool_use
end
```

There are two exits: no message came back, or `stop_reason` is something other than `:tool_use`. Logging lets the error continue to Claude, which handles it. Replace the `logger.error` line (your own logger) with `raise` to stop the loop instead.